**The `Stop` hook in hosted and self-hosted cloud sessions**

The `Stop` hook is the Claude Code hook that runs when Claude finishes responding. Anthropic-hosted cloud sessions run one that prompts Claude to commit and push its work. The self-hosted runner, which executes cloud sessions on your infrastructure in public beta on Team and Enterprise plans, doesn't install such a hook. In its absence, uncommitted changes at the end of a session exist only on the runner's disk. The **Create PR** button in claude.ai/code also remains inactive until the branch exists on the remote.